**Q: I'm curious about the backstory. Claude Code already had slash commands, hooks and so on, so what made Anthropic add plugins on top of all that?**

Anthropic's stated reason was sharing. Slash commands, agents, MCP (Model Context Protocol) servers, and hooks are extension points, meaning ways to customize Claude Code. In its October 9, 2025 announcement, Anthropic said that as it rolled these out, it had seen users build increasingly powerful setups that they wanted to share with teammates and the broader community. "We built plugins to make this easier," the company wrote. A plugin packages any combination of those extension points into a collection that installs with a single command.